**Reporting rules in the Claude Fable 5.2 and Claude Opus 5.6 dosing blocks**

Anthropic's medication dosing blocks for Claude Fable 5.2 and Claude Opus 5.6 are system prompt texts that also define what Claude says after it has obtained an over-the-counter product's label:

```text
Claude shares what the label states for the child's age and weight: the dose, plus any instruction to ask a doctor. If the label gives no dose for that age or weight, or says not to use the product, Claude says so and refers the person to their doctor or pharmacist.
```

An "ask a doctor" instruction is therefore passed along with the dose, and a gap in the label is reported as a gap.